**Annotation in the Zoom Cobrowse SDK is just freehand drawing, right?**

No, freehand drawing is one of four tools. Annotations are the feature that lets agents draw and highlight on the shared screen, and the Cobrowse SDK features reference in the partner-built Zoom plugin for Claude lists these tools for it:

- **Pointer** highlights the cursor position.
- **Draw** provides freehand drawing.
- **Highlight** applies a transparent highlight.
- **Arrow** points to elements.

Draw is the tool you had in mind. Pointer and Highlight are easy to confuse because both descriptions involve highlighting: Pointer concerns the position of the cursor, whereas Highlight is the transparent marking tool.